A machinery importer needs whole service manuals translated, each as one continuous output, and overnight turnaround is fine. The longest ones exceed the 128K-token output limit that the latest Claude models have on the synchronous Messages API.

The Message Batches API offers a beta option: sending the `output-300k-2026-03-24` beta header allows up to 300k output tokens. It works only with these models:

- Claude Opus 5.5, Claude Opus 5, Claude Opus 4.8, Claude Opus 4.7, Claude Opus 4.6
- Claude Sonnet 5.5, Claude Sonnet 5, Claude Sonnet 4.6
- Claude Haiku 5.5

The importer's developer had planned on Claude Sonnet 5.6, which is absent from that list, as are Claude Opus 5.6 and Claude Fable 5.2. Among the four latest models only Claude Haiku 5.5 qualifies, so he picks it or a listed earlier model such as Claude Sonnet 5.5.